In programmatic tool calling, Claude writes a single code block that calls several tool functions, and Anthropic's code execution sandbox runs that code. The script replaces a series of separate roundtrips, each made of a `tool_use` block (Claude's request to call a tool) and a `tool_result` block (the tool's output). On Claude Platform, a task that would have taken five such roundtrips becomes one script calling all five functions from within the sandbox.